**Which settings affect Sync automatically updates**

**Sync automatically** updates are the ones that Claude Desktop on third-party (3P), version 20.12914.0 or later, makes to the plugins of a marketplace that a user added outside **Code**. Any one of three Claude Desktop keys stops them: `disableAutoUpdates` set to `true`, `disableNonessentialTelemetry` set to `true`, or `userPluginMarketplacesEnabled` set to `false`. Two Claude Code settings have no effect here. `DISABLE_AUTOUPDATER` doesn't stop these updates, and `FORCE_AUTOUPDATE_PLUGINS` doesn't turn them back on.